# Tier arithmetic: why one screenshot fits some Claude models and not others (Python)

Claude models belong to a standard or a high-resolution tier, and each tier caps edge length and visual tokens (one token per 28×28 patch). Anthropic's reference helper takes both caps as arguments.

```python
import math


def count_image_tokens(width: int, height: int) -> int:
    return math.ceil(width / 28) * math.ceil(height / 28)


def resized_size(width, height, max_edge=1568, max_tokens=1568):
    def fits(w, h):
        return (
            math.ceil(w / 28) * 28 <= max_edge
            and math.ceil(h / 28) * 28 <= max_edge
            and count_image_tokens(w, h) <= max_tokens
        )

    if fits(width, height):
        return (width, height)
    if height > width:
        resized_h, resized_w = resized_size(height, width, max_edge, max_tokens)
        return (resized_w, resized_h)
    aspect_ratio = width / height
    lo, hi = 1, width
    while lo + 1 < hi:
        mid = (lo + hi) // 2
        if fits(mid, max(round(mid / aspect_ratio), 1)):
            lo = mid
        else:
            hi = mid
    return (lo, max(round(lo / aspect_ratio), 1))


print(resized_size(1920, 1080))              # (1456, 819)
print(resized_size(1920, 1080, 2576, 4784))  # (1920, 1080)
```

A 1920×1080 image covers 69 × 39 = 2,691 patches, and its width rounds up to 1,932. With the high-resolution limits, `max_edge=2576` and `max_tokens=4784`, both checks pass and the input comes back unchanged, meaning no resize is required.

The standard-tier defaults of 1568 and 1568 fail both checks. The helper then binary-searches widths between 1 and 1920 and settles on 1456×819, which costs 52 × 30 = 1,560 tokens. One more pixel of width needs a 53rd column, and 1,590 tokens is over budget. A taller-than-wide image would first be swapped through the recursive call. Results always describe the size before padding.

The Messages API draws the same line for an image block carrying `"transformations": { "oversized_image": "error" }`, which forbids resizing. This screenshot passes on the high-resolution tier and is rejected on the standard tier, with every model named on the request taken into account.

Token arithmetic does not settle acceptance. The Token counting endpoint also estimates cost from dimensions without fully processing the image, so an image that counts successfully can still exceed the Messages request limits.